**Q: We haven't hooked any tools up to Claude yet. Do we need to connect something before the claude-tag-oncall plugin is usable?**

No. The claude-tag-oncall plugin, which lives in Anthropic's anthropics/claude-tag-plugins GitHub repository and provides oncall skills for @Claude in Slack, requires no connected tools to get started. With nothing connected, its skills ask the people present for pastes and links. If your team's alerts already post into Slack, the plugin has Claude work from those posts directly. Starting without connections has a real limit, though: the plugin's README calls a monitoring connector "extremely important, not a nice-to-have", because without one an investigation has no live metric access.